Habits from other tools trip up a developer configuring a kayak-rental outfit's reservations agent: a bare `45` for a delay, and `2_000` for a connection cap because it's easier to read.

A self-hosted Claude Managed Agents server expects specific formats for its setting values. A duration is a number followed by a unit, as in `30s`, `5m`, or `1h`. An integer is plain digits only, which rules out a sign, a leading zero, and an underscore. Corrected, the two settings read:

```yaml
server:
  shutdown_delay: 45s
  max_connections: 2000
```

Here `server.shutdown_delay` is how long the server keeps serving after a stop signal (at most `5m`), and `server.max_connections` caps the open connections.

Lists have two spellings, depending on where they're set. In the YAML settings file, a list is a YAML list. In an environment variable, the same items form one comma-separated string.